Year Notation is one of the formatting requirements in the earnings-analysis skill's report template, part of the earnings-reviewer agent plugin in Anthropic's financial-services repository. It attaches a single letter to a period label in the earnings update report. The letter A marks an actual result, as in Q3'24A, and the letter E marks an estimate, as in Q4'24E.